One cell stayed empty in the cost spreadsheet for a houseplant-diagnosis app: the price of the reasoning that Claude does before it names a likely cause of yellow leaves. The developer had searched for that rate for an hour.

The cell can be deleted. On Claude Platform this reasoning is called thinking, and it has no price of its own. Tokens that Claude spends on thinking are billed as output tokens, at the output price of whichever model handles the request. When the user asks a follow-up question and thinking blocks from earlier turns stay in the context, those blocks are billed as input tokens at the model's input price.

The spreadsheet therefore needs only the model's usual token prices. With Claude Opus 5.5, at $4 per million input tokens and $20 per million output tokens in USD, new thinking falls under the $20 rate.